Before adding a status line built from Claude's notes between tool calls, a developer may ask how the feature is classified for data handling. Calls to `/v1/messages` that include `thinking` are the ones the classification addresses, and the restrictions for Covered Models still hold. Within those limits, the progress updates beta, requested with `thinking-display-updates-2026-08-18`, is eligible for zero data retention.